One employee can be counted in two product lines of the same monthly Claude Enterprise summary. Imagine someone who used Cowork early in the window and then started on Chat and Cowork unified (claude.ai chat with Cowork's features). The window spans both periods, so the Claude Enterprise Analytics API can include that person in the Cowork count and in `chat_cowork_unified_monthly_active_user_count`. The same overlap is possible with `chat_cowork_unified_weekly_active_user_count`. It can occur with `chat_cowork_unified_daily_active_user_count` too, on a day when part of the activity is still reported under chat or Cowork.